At the end of each term, a music school's report generator sends one asynchronous Claude request per student and then closes the client as its final step. A few reports go missing, and the error recorded for them is `RejectedExecutionException`.

The order of operations is the cause. In the Anthropic Java SDK, an async call returns a `CompletableFuture` before the work is done, and closing the client while calls are still in progress can make a call fail with that exception. The generator has to keep each future and wait for it first:

```java
CompletableFuture<Message> message = client.async().messages().create(params);
Message report = message.join(); // wait for the call to finish
```

Here `client` is an `AnthropicClient` and `params` is one student's `MessageCreateParams`. With many students, collect the futures in a list, wait until every one has finished, and close the client only after that.